**Claude Tag API: tasks it leaves to claude.ai**

The Claude Tag API (beta, Claude Enterprise only) manages Claude Tag in Slack, but it doesn't cover all administration. Tasks that remain in claude.ai include:

* Connecting or disconnecting a Slack workspace or Enterprise Grid
* Changing the organization's Slack defaults, on the **Slack** page in Claude Tag settings
* Deleting a Claude Tag Bundle
* Managing Claude Tag spend limits
* Changing a Claude Tag setting outside the six settings that the API exposes

These are examples of such tasks and not a complete list.